**Use Terminal** (`claudeCode.useTerminal`) is a setting of the Claude Code VS Code extension that switches it to terminal mode. In terminal mode, the Claude icon in the editor opens the Claude Code command-line interface (CLI) instead of the chat panel. To turn it on, search VS Code's settings for `claudeCode.useTerminal` and check the box. The mode requires the standalone Claude Code CLI to be installed.